Kwame's Claude Code plugin installs its npm packages at session start, and he can see them in `~/.claude/plugins/data/<id>/node_modules`. The plugin's MCP server still can't find them, because its code lives in a different directory.

The server needs to be told where the packages are. `${CLAUDE_PLUGIN_DATA}` is the variable for the plugin's data directory, which survives updates, and Claude Code substitutes it in MCP server configurations. Once the dependencies are installed there, the server can set `NODE_PATH` to `${CLAUDE_PLUGIN_DATA}/node_modules` in its `env`:

```json
"mcpServers": {
  "telegram": {
    "command": "node",
    "args": ["${CLAUDE_PLUGIN_ROOT}/server.js"],
    "env": { "NODE_PATH": "${CLAUDE_PLUGIN_DATA}/node_modules" }
  }
}
```

The server code runs from `${CLAUDE_PLUGIN_ROOT}`, the install directory, while its packages come from the data directory.